A former chemistry teacher, Tomasz, now codes a video script generator. His app already sorts topics by genre, but for teaching topics he has only the instruction "explain this", and he wants wording that makes hard subjects easy to follow on screen.

His app is a routing workflow, a pattern in which Claude categorizes the input and a second call uses a prompt specialized for that category. The missing piece is the specialized prompt for the Educational category. An example reads:

```
Develop a clear, engaging script about [TOPIC] that transforms complex information into digestible insights using relatable examples and thought-provoking questions.
```

`[TOPIC]` is a placeholder for what the user typed. If a user enters "covalent bonds" and the topic is classified as Educational, the app fills in those words and sends the prompt to Claude to produce the script.